`QualityMonitor` is a complete C++ example class in the Windows Meeting SDK service-quality guide of the Zoom plugin for Claude, which lives at `partner-built/zoom-plugin` in the `anthropics/knowledge-work-plugins` GitHub repository. The class inherits from `IMeetingServiceEvent`, the interface that carries meeting event callbacks. Its constructor takes an `IMeetingService*` and stores the pointer in the private member `m_meetingService`. The example leaves a comment saying that the other required `IMeetingServiceEvent` methods must still be implemented.

```cpp
class QualityMonitor : public IMeetingServiceEvent {
public:
    QualityMonitor(IMeetingService* meetingService) 
        : m_meetingService(meetingService) {}

private:
    IMeetingService* m_meetingService;

    // ... implement other required IMeetingServiceEvent methods
};
```